**Q: I opened the balance report from the TRES plugin and each wallet has a purple box on top and a table underneath. What am I looking at, exactly?**

A: That is the per-wallet card of the `tres-asset-balance-validation` skill, which belongs to the TRES Finance plugin for Claude Code and checks TRES balances against DeBank. The purple-themed box at the top is the DeFi Positions box. It lists position assets, each with a purple dot indicator, a protocol label and dual status badges: a `POSITION` badge plus `MATCH`, `MINOR` or `MAJOR` when the row has a TRES match. The table below holds regular tokens. For each asset it shows the symbol, the chain, the TRES amount with its fiat value, the DeBank amount with its fiat value, the delta % with the fiat delta, and a status badge.